"If I ask Claude to summarize our project channel, where do those messages go?" a product manager asks before connecting Slack to Claude Desktop on third-party (3P). A colleague guesses that the answer changes if the company registers its own Slack app.

For these two data paths it doesn't. Whether users sign in through Anthropic's Slack app or the organization's own, the connection from the user's device to Slack doesn't go through Anthropic.

The messages themselves follow a second path. Slack messages that Claude reads or writes become part of the conversation, and the conversation goes to the organization's inference provider. The product manager therefore needs to know which provider is configured. With Microsoft Foundry, the Claude API, Claude Platform on AWS, or Claude Models on Google Cloud (Anthropic managed), conversation content reaches Anthropic-operated infrastructure, so the channel's messages do too.